**Q: How do I name a grader and make it count more? And what's `arm`?**

In a Claude Code plugin eval case (v2.1.269 or later), each file under `graders/` is one pass/fail check, named by its filename without `.md`. Its frontmatter takes three common keys plus the options for its type:

- `type` is required.
- `weight` is the grader's relative weight in the run's score. It defaults to `1` and accepts any positive number.
- `arm` is unset by default and concerns two-arm runs, which compare the plugin with no plugin. `with-only` leaves the grader out of scoring in such a run, and `both` forces scoring in both arms for a grader that Claude Code would otherwise exclude.

A file `graders/has-summary.md` defines the grader `has-summary`:

```markdown
---
type: regex
pattern: Summary
weight: 2
---
```